`engine.py` and `pipeline.py` are two Python modules in the folder of the content moderation cookbook, `capabilities/content_moderation`, in the anthropics/claude-cookbooks GitHub repository. The cookbook's guide imports them, and the cookbook's evaluation uses those same two files when it runs the full moderation pipeline on labeled samples and compares each decision with its expected label. The cookbook is titled "Content policy enforcement with Claude".